**Troubleshooting: an inventory tool sees collections but cannot look inside them**

*What happens.* A reporting tool on Claude Platform on AWS runs under an IAM role that allows only `aws-external-anthropic:List*`. It enumerates vaults, memory stores, environments and webhooks without trouble. It is denied as soon as it asks for the credentials in a vault or the memories in a store.

*Why.* For these resources a `List` action covers the top-level collection route alone. A read route that contains a resource ID maps to the `Get` action, even when the response is itself a list.

| Works with the `List` action | Needs the `Get` action |
| --- | --- |
| `ListVaults`: `GET /v1/vaults` | `GetVault`: `GET /v1/vaults/{id}`, `/credentials`, `/credentials/{id}` |
| `ListMemoryStores`: `GET /v1/memory_stores` | `GetMemoryStore`: `GET /v1/memory_stores/{id}`, `/memories`, `/memories/{id}`, `/memory_versions`, `/memory_versions/{id}` |
| `ListEnvironments`: `GET /v1/environments` | `GetEnvironment`: `GET /v1/environments/{id}`, `/work`, `/work/{work_id}`, `/work/stats` |
| `ListWebhooks`: `GET /v1/webhooks` | `GetWebhook`: `GET /v1/webhooks/{id}` |

The short paths in the right column continue the `{id}` route before them. `GET /v1/environments/{id}/work/poll` is an exception to the pattern, because polling belongs to `ProcessEnvironmentWork`.

*Fix.* Add the `Get` action for each resource the report opens. `GetVault` adds credential listings while never returning secret fields. `GetMemoryStore` adds the memories themselves and their version history, so grant it only if the report needs store contents or metadata. For webhooks, `GetWebhook` and `ListWebhooks` are the full read set, and the tool needs none of the four write actions (`CreateWebhook`, `UpdateWebhook`, `DeleteWebhook`, `RotateWebhookSecret`).